**Where Claude Code's config backups went in February 2026**

Config backup files from Claude Code used to sit directly in the home directory root, where they added clutter. To tidy that up, the 2.1.47 release of February 18, 2026 moved them into a dedicated folder. Someone looking for a config backup after that change would find it under `~/.claude/backups/`.